**Working with subsessions in a Zoom Video SDK web app**

An app built on the Zoom Video SDK for Web creates subsessions with `createSubsessions(names)` and opens them with `openSubsessions(rooms)`. It can broadcast a message with `broadcast(message)`, read the subsessions as a `Subsession[]` from `getSubsessionList()`, and close every one with `closeAllSubsessions()`. According to the web reference in the partner-built Zoom plugin in anthropics/knowledge-work-plugins, all five calls are methods of the `SubsessionClient` feature client.

```typescript
// subsessionClient is a SubsessionClient
subsessionClient.createSubsessions(names);
const list = subsessionClient.getSubsessionList(); // Subsession[]
subsessionClient.broadcast(message);
subsessionClient.closeAllSubsessions();
```